Someone at a small publishing house has proposed giving a new editor a certain role in the company's Claude organization. Farida, who manages the office's software accounts, first wants to see what that role actually permits.

The Claude Compliance API exposes this directly. Its endpoint for listing the permissions of a Compliance Role, the API's name for these organization roles, is:

```
GET /v1/compliance/organizations/{org_uuid}/roles/{role_id}/permissions
```

Farida fills in two path parameters. `{org_uuid}` identifies the publishing house's organization, and `{role_id}` identifies the role under discussion. The path extends the one that retrieves a single role, `/v1/compliance/organizations/{org_uuid}/roles/{role_id}`, by adding `/permissions` at the end. With the returned list of permissions in hand, she can tell her colleagues whether the role suits the editor's work.